**Removing every domain restriction still leaves grading offline**

An agent in Claude Managed Agents (beta) can have web search and web fetch enabled with both domain lists omitted, so that no per-tool list limits its sites. Even then, one participant in an outcome-driven session cannot search or open a page: the grader. It always runs without `web_search` and `web_fetch`, which means that `allowed_domains`, `blocked_domains`, and the other web tool settings have no way to give it web access.